**Q: What do I actually get at the end of onboarding in Claude for Manufacturing?**

The `onboarding` skill produces six outputs:

1. The `## Plant context` memory block, the authoritative configuration.
2. The config profile page, an HTML rendering of that block.
3. The setup summary, in plain language.
4. The time configuration report, covering time zones, shift and day boundaries and the offset self-check.
5. The gaps list: every missing item, the skills it affects and how each one degrades.
6. The connector options table, for named systems other than the four supported connectors (Microsoft 365, Oracle NetSuite, Infor M3 and Autodesk Fusion).

The skill calls the gaps list its most useful output.